**Claude Mythos Preview and editor tool overhead**

*Claude Mythos Preview has no version number in its name. Does it count as "4.6 and earlier" or "4.7 and later" for the text editor tool's extra tokens?*

It belongs with the later group. On Claude Mythos Preview (`claude-mythos-preview`), the text editor tool version `text_editor_20250728` needs 974 additional input tokens, the same as on Claude 4.7 and later models. The lower figure of 745 tokens applies to Claude 4.6 and earlier models and not to Claude Mythos Preview.

These 974 tokens come on top of the request's base tokens. The request otherwise follows the standard input and output token pricing for the model, like any other tool used with Claude.